**We're migrating to a new environment and want to block fresh sessions on the old one without killing what's in flight. Does Claude Managed Agents have something for that?**

ArchiveEnvironment does this. In Claude Managed Agents (beta), the call is:

```
POST /v1/environments/{environment_id}/archive
```

Once it succeeds, new sessions cannot reference the old environment, existing sessions continue, and the environment becomes read-only.

Plan the cutover around one restriction: archiving cannot be reversed. Archived is the terminal state, and no unarchive operation exists, so the old environment can't serve as your rollback target for new sessions afterward. Confirm that the replacement works first, and point every caller that creates sessions at it before you archive. In the Python and TypeScript SDKs the method is `client.beta.environments.archive`.